**Reviewing what a self-hosted agent remembered**

*New to Claude Managed Agents. Since my own worker handles the memory files, do I need to build tooling to watch memory activity and fix a bad entry?*

The existing tools cover both. For memory stores used in self-hosted sandboxes (beta), memory versions, redaction, and viewing or editing memories in the Claude Console all work as they do for cloud sessions. A bad entry can be opened and edited in the Console.

To watch activity, read the session's event stream. The agent's memory reads and writes appear there as ordinary tool events, because the agent works on memories with its usual file tools. A `write` or `edit` event reflects a change to the local copy, which the worker uploads later.